The security model for Claude Managed Agents self-hosted sandbox environments is a shared responsibility model. In this beta feature, Anthropic keeps running the agent while tool execution happens in infrastructure you control. Tool inputs and outputs still travel to Managed Agents on Anthropic's side so that the model can receive results and decide what to do next.